# `permissionDecision: "deny"`

`permissionDecision` is the output field a Claude Code `PreToolUse` hook uses to report its decision on a pending tool call, and the value `"deny"` blocks the call. The hook prints the field to stdout inside a `hookSpecificOutput` object, next to the event name and a reason:

```json
{
  "hookSpecificOutput": {
    "hookEventName": "PreToolUse",
    "permissionDecision": "deny",
    "permissionDecisionReason": "Destructive command blocked by hook"
  }
}
```

Claude Code reads this JSON, stops the tool call, and shows Claude the text in `permissionDecisionReason`.